**Q: A 500 kB PDF is tiny by today's standards, so letting Claude fetch research papers should cost next to nothing, right?**

Small on disk is not small in tokens. Claude's web fetch tool has no fee of its own on the Claude API, but fetched content that enters the conversation context is billed at standard token costs. Typical sizes work out like this:

- Research paper PDF (500 kB): about 125,000 tokens
- Large documentation page (100 kB): about 25,000 tokens
- Average webpage (10 kB): about 2,500 tokens

One such paper uses roughly as many tokens as fifty average webpages. The `max_content_tokens` parameter protects against fetching oversized content by accident. In the Messages API it goes on the tool entry, with a limit chosen for your use case and budget. The value below is only an illustration:

```json
{"type": "web_fetch_20250910", "name": "web_fetch", "max_content_tokens": 25000}
```